**A 400 or 403 error tied to retention after moving to Claude Opus 5.6**

A 403 error on Claude Models on Google Cloud (Google managed), or a 400 error on the Claude API, can appear after a switch from Claude Opus 5.5 to Claude Opus 5.6 because of retention settings. The Google Cloud error lasts until the developer turns on data sharing. The cause is the newer model's breaking change: 30-day data retention is mandatory, except for organizations eligible for zero data retention (ZDR) with this model. The earlier model didn't impose it, so Legacy ZDR and cloud platform users may have to enable retention first.